**What language does the feedback in Pratham's Anytime Testing Machine come in? I teach science, and I'm curious what happens to technical vocabulary.**

According to Sravana Chandra, AI Lead at Pratham, Claude readily produced feedback in a mix of Hindi and English for the Anytime Testing Machine, the nonprofit's practice assessment system. Most of the text stayed in Hindi, with English terms used where they were relevant, and scientific terms were Chandra's example. Chandra's words were: "Given Claude's linguistic capabilities, it was readily able to handle feedback generation in a mix of Hindi and English, using English terms where relevant (such as for scientific terms) while keeping most of the text in Hindi." The Claude case study on Pratham calls this multilingual fluency a key advantage for feedback generation.